An engineering manager named Priyanka has drafted a checklist of every Claude tool her company uses. Developers work in Claude Code, analysts keep Claude Desktop open all day, and she expects to configure processing location separately for each one, plus whatever runs behind the scenes.

One setting handles all of it. On a usage-based Claude Enterprise plan, US-only inference keeps inference, meaning the model processing that produces Claude's responses, on servers in the United States. Once it is on, it reaches usage across all the Claude apps, Claude Code and Claude Desktop included. Background processing is covered too, such as generating conversation titles and memory. Priyanka can reduce her checklist to a single organization-level toggle, keeping in mind that connectors and data storage sit outside what it controls.